**`federated_actor` on Claude Platform on AWS**

`federated_actor` is the sender type of a flagged message on Claude Platform on AWS, found in `actor` when you read the message through the Safety Cases API (beta, part of the Compliance API). It names the AWS caller in two fields. `provider.signed_principal` holds the ARN of the IAM principal, which AWS signs. `subject` holds the caller's identifier, and when that is a role session's ARN, the caller might have picked the session name.